Evaluator-optimizer workflows, in which one AI system generates content and another critiques it in repeated cycles, are recommended by Anthropic's "Building Effective AI Agents" guide under two conditions: clear evaluation criteria exist, and iterative refinement through AI feedback loops provides demonstrable value. The guide says the pattern excels at content creation requiring nuance, such as literary translation, as well as code generation with security requirements, professional communications where tone matters, and research tasks needing multi-step reasoning with validation.